**I'm new to the Meridian AI plugin for Claude and glanced at its tools. It looks like every one of them is a search. Is there anything else in there, and what can it search anyway?**

Most are searches, but not all. Of the 13 tools on the Meridian AI plugin's Claude marketplace listing, ten are search tools and three are not. The search tools cover companies, deals, documents, document content, emails, interactions, meetings, notes, people and reports, each named with a `search_` prefix, as in `search_deals` or `search_document_content`. The three exceptions are `get_report_data`, `list_filter_attributes` and `whoami`. Reports are the one subject found in both groups: `search_reports` is among the search tools, while `get_report_data` is among the non-search ones.